Default effort values on the Claude API split four models into two groups. Claude Fable 5.2 stands alone at `high`. Claude Opus 5.6, Claude Sonnet 5.6 and Claude Haiku 5.5 are all at `medium`. Effort is the parameter that steers how much a model thinks under adaptive thinking. When a model has no default effort value listed, it does not support the parameter.